Last week Devon spent an hour with Claude Code sorting out a slow import job, and today he needs that conversation again. He recalls that the title mentioned invoices, import and a timeout, but not how the words were arranged. Suppose the title was "Fix timeout in invoice import" and what he types is "import timeout".

The search in `/resume`, the Claude Code command for returning to an earlier conversation, handles this. Claude Code 2.1.359 (January 5, 2027) improved `/resume` search to find a conversation by its title's words in any order. Devon runs `/resume`, searches with the title words he remembers, and the match no longer depends on his reproducing their sequence. The improvement concerns the words of the title, so those are the ones to type.